Among its high-level scenarios, the `build-zoom-phone-integration` skill (the Zoom Phone reference in the partner-built Zoom plugin of Anthropic's knowledge-work-plugins repository) describes one for text messaging and one for live monitoring. The SMS engagement workflow is built with the URI scheme `zoomphonesms://` and `zp-sms-log-event`. The real-time operational board is driven by `phone.*` webhook events.